**Claude API through Microsoft Foundry under Anthropic's BAA**

The Claude API through Microsoft Foundry is eligible under Anthropic's Business Associate Agreement (BAA) with the HIPAA configuration enabled. Eligibility holds for both hosting options, Anthropic-hosted and Microsoft-hosted. Some features are not available in Foundry, and the Compliance API is one of them. This status belongs to the API only; Claude Code through Microsoft Foundry is available but not covered under the BAA.